**Going straight to a plugin's install step in VS Code**

Someone who already knows which plugin they want can reach its install step by typing a command in the Claude Code VS Code extension. That route was added on December 18, 2026, in version 2.1.353. The plugin's marketplace is given either as a source after a flag or as a name after `@`, and both forms use `/plugin install`:

```
/plugin install <plugin> --marketplace <source>
/plugin install <plugin>@<marketplace>
```